Saving a Security posture attestation again with the same value is recorded as `renewed` in the Activity Feed of Anthropic's Compliance API, but older records can show it under another name. An `org_security_control_attestation_updated` activity whose `created_at` falls on or before October 23, 2026 (UTC) may report such a save with `action` set to `changed`. The sign is that `status`, the attestation's value, matches `previous_status`, the value before the save.